# Troubleshooting: a local MCP server is missing from Claude Desktop

**Symptom.** You added a local Model Context Protocol (MCP) server, such as the Filesystem Server, to `claude_desktop_config.json`, the JSON file that tells Claude Desktop which servers to start. The server does not show up in the app.

**Steps, in order.**

1. Restart Claude Desktop completely. The app loads a new configuration only after it has been fully quit and started again.
2. Check the syntax of `claude_desktop_config.json`.
3. Inspect every file path in that file. Each one has to be valid, and each one has to be absolute. `/Users/username/Desktop` has the right form, and a relative path does not.
4. Open the MCP logs to learn why the server is not connecting. Claude Desktop keeps them in a folder that depends on the operating system:

| Platform | Log folder |
|---|---|
| macOS | `~/Library/Logs/Claude` |
| Windows | `%APPDATA%\Claude\logs` |
| Linux | `~/.config/Claude/logs` |

5. Start the server yourself from a command line and watch for errors. For the Filesystem Server, substitute your own computer username for `username`, exactly as you did in the configuration file.

On macOS or Linux:

```bash
npx -y @modelcontextprotocol/server-filesystem@2.4.1 /Users/username/Desktop /Users/username/Downloads
```

On Windows, in PowerShell:

```powershell
npx -y @modelcontextprotocol/server-filesystem@2.4.1 C:\Users\username\Desktop C:\Users\username\Downloads
```

These commands use the same package, pinned version and directories as the standard configuration, so the terminal shows whether the server itself reports an error when Claude Desktop is not involved.

**If nothing here works.** The MCP debugging guide offers better debugging tools and more detailed guidance.